**Parallel work in Claude Code without an agent team**

Parallel work and delegation don't always call for an agent team, Claude Code's experimental setup of a lead and teammates. When you need research or verification done inside one session and the helpers have no reason to coordinate with each other, use subagents. When you already run several sessions and want Claude to carry findings from one to another, use cross-session messaging. To operate multiple sessions on your own, with no automated team coordination, turn to Git worktrees.